An administrator who wants a script to report spending, manage members or read activity records in a Claude organization has two things to do. Getting a credential comes first, and Claude Platform provides Admin API keys and tokens for that purpose. Picking the right API comes second: token usage and cost belong to the Usage and Cost Analytics API, membership to the Admin API, activity records to the Compliance API, and reports on Claude Code or Claude Enterprise use to the Analytics APIs.